**My dotfiles set `XDG_CONFIG_HOME` on Linux. Our Ruby app returns 401 from the Claude API even though `ant` is signed in. Related?**

Very likely. On Linux and macOS with `XDG_CONFIG_HOME` set, the `ant` CLI uses `$XDG_CONFIG_HOME/anthropic`, while the Python, Java, Ruby and PHP SDKs read `~/.config/anthropic/`. The Ruby SDK can therefore miss the profile from `ant auth login` or find an older one, which shows up as a 401 or a credential error. Windows has a similar mismatch: the PHP SDK before 1.11.0 reads a different folder from `ant`. To fix it, point `ANTHROPIC_CONFIG_DIR` at the `Config dir` that the status command shows:

```sh
ant auth status
export ANTHROPIC_CONFIG_DIR="<Config dir value>"
```